**Can I try out my Claude Code plugin marketplace on my laptop first, or does it have to be pushed to a git host before anything works?**

You can run the whole thing locally. A marketplace is just a directory with a `.claude-plugin/marketplace.json` catalog, and Claude Code accepts a local directory. The sequence is:

1. Create the marketplace directory and copy a plugin into it.
2. Write `marketplace.json`.
3. Check it with `claude plugin validate ./my-marketplace`.
4. Register it with `claude plugin marketplace add ./my-marketplace`, then install the plugin with `claude plugin install my-first-plugin@my-marketplace`.
5. Confirm the plugin loaded with `claude plugin list`.

You need an existing plugin to list before you begin. After you host the marketplace somewhere reachable, your users follow this same loop, so the local run previews their experience.